**Opus at low effort, Sonnet at high effort, Fable at low effort**

Opus at low effort, in Lydia Hallie's July 7, 2026 Claude Code analogy, is five minutes with an experienced expert: it brings patterns and gotchas found nowhere in the codebase but gives the code only a quick read. Sonnet at high effort is a really good generalist given the whole afternoon to read everything, run things and double-check, with less "I've seen exactly this before" recognition. Fable, even at low effort, is the specialist who glances at a problem everyone else is stuck on and spots what no one else would.